**Q: Claude Code on Amazon Bedrock sometimes sits for ages after a stream fails instead of retrying quickly. Can I get the old timing back?**

You can. Claude Code 2.1.354, released December 21, 2026, changed two kinds of Amazon Bedrock requests: those made with betas off, and those that follow a failed stream. They were changed to wait up to 15 minutes and to retry less. The new behavior doesn't apply when `CLAUDE_CODE_RETRY_WATCHDOG` is set.

To undo the change, set the environment variable `CLAUDE_STREAM_IDLE_TIMEOUT_MS` to 300000:

```bash
export CLAUDE_STREAM_IDLE_TIMEOUT_MS=300000
```